**`tool_search_tool_bm25_20251119`: natural language queries**

`tool_search_tool_bm25_20251119` is the BM25 variant of the tool search tool in the Claude API, a server-side tool that finds relevant tools in a catalog and loads them on demand. With this variant, Claude 4.5 and later models search using natural language queries, and each query has a maximum length of 500 characters. The variant is enabled by placing this JSON entry in the request's `tools` array:

```json
{
  "type": "tool_search_tool_bm25_20251119",
  "name": "tool_search_tool_bm25"
}
```